"Download files" is the Claude Desktop option that saves data from Dispatch, the retired Claude Cowork beta, as a zip file in the Downloads folder. It is offered on all plans. For Team, Enterprise, and Free plans, and for accounts with zero data retention or other compliance restrictions, it is the only export option. There is one exception: organizations with the HIPAA configuration applied can use neither "Download files" nor the other option, "Copy to project."